To collect the result of a long MCP (Model Context Protocol) server job after sending your Claude Code session to the background, attach to that background session and ask Claude. This works if the job, an MCP task, moved over with the session. On v2.1.330 or later it does so under these conditions: the current main conversation started it, Claude wasn't made to wait, the server is a remote one, and the server's configuration contains no `headers` and no `headersHelper`.